In `values.yaml` for a Helm install of a Claude Enterprise MCP tunnel, `tunnel.connectTokenSecret` selects which Secret supplies the connect token. To move the install to a new Secret that you created, note the old name found there, enter the new name, and apply the change. Wait for all old pods to go away and for each new pod to be Ready, meaning connected to Anthropic. Should the new pods not become Ready, keep the old token, restore the old name, and apply again.